**Q: Which values are baked into `agent-builder.yml` in the riv2025-long-horizon-coding-agent-demo?**

LEARNINGS.md in Anthropic's archived AWS re:Invent 2025 demo lists four hardcoded values in this GitHub Actions workflow, all marked "[must fix]", meaning that each breaks the workflow for a new deployment:

1. The top-level `env.AWS_REGION`, set to `us-east-1`.
2. The top-level `env.AGENTCORE_AGENT_ID`, set to a fixed AWS Bedrock AgentCore runtime ID.
3. The `--agent-arn` flag of the `invoke_agent.py` call, which holds a full ARN with account number and region: `arn:aws:bedrock-agentcore:us-east-1:<ACCOUNT_ID>:runtime/${AGENTCORE_AGENT_ID}`.
4. The `--region us-east-1` flag of the same call.

The account number, shown above as the placeholder `<ACCOUNT_ID>`, appears literally in `--agent-arn` even though `AGENTCORE_AGENT_ID` is already parameterized through the env block.